**`offered by your organization` in `/plugin`**

Marketplaces tagged `offered by your organization` in Claude Code's `/plugin` view come from the Enterprise Admin Console, where an administrator adds them under **Desktop 3P > Plugins > Plugin marketplaces**. That configuration also explains why `/plugin directory` is unavailable and why plugins installed from the directory fail to load. If an expected marketplace is absent from the terminal, it may be one Claude Code leaves out, such as a marketplace relying on a helper script or assigning a level to each plugin.